**Half our team calls our Claude writing assistant "open-ended" and half doesn't. How do we settle it for EFS, and does it matter?**

Settle it with Anthropic's test for promptable and non-promptable offerings. Under Enterprise Frontier Safeguards (EFS), which is in beta for customer traffic, an offering counts as promptable when end users can send open-ended prompts and get open-ended output back. The result matters twice. It affects which of your customers must be eligible for EFS, and it can affect whether you may offer EFS for the product at all, since some approved companies can't offer it for a promptable offering. If the test says promptable and you're unsure where your company stands, ask Anthropic before starting setup, through your account team or, without one, the Anthropic sales team.